**Three mistaken beliefs about controlling Claude's extended thinking**

Extended thinking is the deprecated Claude API setting in which `budget_tokens` gives an earlier Claude model a fixed thinking budget. Developers who bring assumptions from other settings often expect behavior that it doesn't have.

**"Enabling thinking means Claude reasons after every tool result."** By default, a model running extended thinking thinks a single time, when the turn begins. Thinking that follows tool results is called interleaved thinking, and it requires the `interleaved-thinking-2025-05-14` beta. That beta works only on certain models.

**"Any model with extended thinking honors the interleaving beta."** Claude Opus 4.6 (`claude-opus-4-6`) shows otherwise. It is a supported model for extended thinking, yet it ignores `interleaved-thinking-2025-05-14`. An agent on Claude Opus 4.6 that needs to reason about what its tools returned should use adaptive thinking, which is `thinking.type` set to `adaptive`.

**"Raising effort makes the thinking deeper."** With extended thinking, depth comes from the budget. A developer who adjusts effort and sees the same thinking should adjust `budget_tokens`. Effort is still meaningful on Claude Opus 4.5 (`claude-opus-4-5-20251101`), where it shapes the entire response and operates alongside the budget.

The matching actions are short:

| Observation | Action |
|---|---|
| No thinking after tool results | Send the interleaving beta on a model where it works |
| The same symptom on Claude Opus 4.6 | Switch to adaptive thinking |
| Effort changes leave thinking unchanged | Change `budget_tokens` |